**What does a "connector" in Claude actually do? I keep seeing the word and assumed it was just a way to upload files.**

It does something different from an upload. A connector links Claude to an outside app or service, such as your calendar, your documents or your issue tracker. Once the link is in place, Claude can find information in that service and take actions there for you.

With a calendar connector, for example, you can ask Claude what is scheduled tomorrow afternoon. With an issue tracker connector, you can ask it to summarize the open issues assigned to you. You add connectors to your own Claude account in claude.ai or the Claude desktop app, and Anthropic's Connectors directory lists the ones that Anthropic and other providers offer.